**No adoption in `ant apply`**

`ant apply` in the Anthropic CLI has no way to take over a Managed Agents resource that came into being through another route. The Console, `ant beta:agents create` and the SDKs all produce resources that it cannot adopt. Writing a file that describes one of them does not link the two; applying that file creates a second resource alongside the original.